The permissions are ready on the AWS side, and Owen, a school district's technician, now needs the Claude desktop app to let staff log in with their own work identity through a browser.

That is AWS sign-in for Claude Desktop on 3P (Claude Desktop set up with a third-party inference provider) on Claude Platform on AWS. Owen opens **Developer > Configure Third-Party Inference…** and, in the **Connection** section, sets **Inference provider** to **Claude Platform on AWS** and **Credential kind** to **Interactive sign-in**. He completes the connection fields.

With this method the administrator lists the models, so he adds at least one under **Models**, such as `claude-sonnet-5-5`.

Next he clicks **Test connection** and signs in when the browser opens. He finishes with **Apply Changes** and **Save & Restart**. Should the app prompt him to sign in once more, he clicks **Sign in with AWS**.